A brewery-management startup's HTTP helper hard-codes one host and attaches an `org:admin` bearer token to every administrative call. The team now also runs on Claude Models on Google Cloud (Anthropic managed) and is considering Claude Platform on AWS, so the helper needs two things to become configurable: the address and the credential.

On both cloud platforms, Admin API requests go to the platform's base URL and authenticate with the platform's credentials. Those replace the usual three options: a Console Admin API key, an `org:admin` access token, or an organization-scoped personal or service account key. On Google Cloud, the right address is the organization-level base URL.

Each platform also exposes a limited list of Admin API endpoints. The workspace endpoints at `/v1/organizations/workspaces` (create, get, list, update and archive) are on both lists.